After training totalVI on CITE-seq data (RNA plus surface proteins), an analyst needs both normalized gene values and protein values with background noise removed. One call supplies both, according to the totalVI reference in the scvi-tools skill of Anthropic's Bio-Research plugin. The RNA matrix arrives as the first element of the returned pair and goes into `adata.layers["totalVI_normalized"]`. The denoised protein matrix arrives second and goes into `adata.obsm["protein_denoised"]`. That call is `model.get_normalized_expression(return_mean=True)`:

```python
rna_norm, protein_denoised = model.get_normalized_expression(return_mean=True)
adata.layers["totalVI_normalized"] = rna_norm
adata.obsm["protein_denoised"] = protein_denoised
```